**Q: Team goal is written. Should only some of our agents be allowed to pitch new projects?**

Yes, that is the practice described in Anthropic's article "Building effective human-agent teams." The article calls the team's ambitious, wide-reaching goal a north star. After it has been clearly written down, humans share it with the agents on their team and then explicitly name which of those agents can proactively recommend new workstreams toward it. The reason given is that it is unlikely that every agent on the team will have the prerequisite skills and trust to suggest work successfully. The article notes that some agents at Anthropic simply complete assigned tasks, while the most important ones propose new projects.